**Sizing a verdict server for full-length conversations**

Ten megabytes is roughly where real request bodies top out for a Claude Enterprise Inference hooks integration, because the model's context window bounds the conversation. The protocol limit is higher, at 64 MiB. Anthropic does not shorten a transcript before posting it to the AI security server that decides whether to allow or deny the request, so a long exchange with big attachments is delivered whole. If the server refuses the body, the outcome is a webhook failure, and an organization using **Allow the request** failure handling would let that prompt reach the model uninspected.